Archie, the agent that the investment bank OffDeal built on the Claude Agent SDK, supported the capacity figures the firm reported in Anthropic's case study. Each banker managed 5 to 8 concurrent deals, with AI handling work across every phase of the deal lifecycle. Each banker also met 2 to 3 new potential clients per day, using AI-generated prep and materials. In its first year, OffDeal closed 8 deals totaling $91M in transaction value with a team of two bankers.